Gabriela, a historian, uploads a stack of long PDF transcripts and asks Claude to compare them with citations. The request comes back rejected before any answer is written, and she wants to know what went wrong.

The Claude Messages API returns HTTP 400 with `error_code: "document_text_limit_exceeded"` in two situations. One is that the request's PDFs hold too much text. The other is that its cited documents and web search results could be split into too many sentences. Gabriela's request includes large PDFs and cited documents, so either condition could apply. The `details` object, `DocumentTextLimitExceededErrorDetails`, repeats the code.

The remedy is to send less text. Gabriela can do that by including fewer transcripts per request, or only the passages that bear on her comparison.